The cheapest-that-works rule for grading a Claude app eval says to pick the least costly method that genuinely measures what matters. It comes with a limit. Cost should not push the choice toward a programmatic check, meaning deterministic and free grading such as contains-substring or schema validation, when the property being measured actually needs judgment.